A disputed refusal is a remark from Claude Opus 5.6 that an earlier refusal looks mistaken. The model might make it when an application informs it of the refusal and then carries on with the conversation. Anthropic's documentation suggests wording for describing a refusal to the model, and using that wording reduces how often Claude Opus 5.6 makes such remarks.